**Quoting retrieved sources with Claude Fable 5.1**

Claude Fable 5.1 is more likely than Claude Fable 5 to reproduce passages of a document without marking them as quotations when it summarizes. The remedy is one complete example of a correct response in the system prompt. The example has three parts: the user's request, the response, and a sentence explaining why the response is correct. In a comparison of two news outlets, for instance, the sample response conveys each outlet's reporting in indirect speech, includes one short marked phrase, and rewords every other claim, and the rationale says so.